While filling in the configuration for a Zoom Virtual Agent web embed, a DevOps engineer named Amara reaches the setting for the deployment region. A colleague has typed a guess into it, and she wants to know which values are actually listed.

The virtual-agent skill in the partner-built Zoom plugin, part of Anthropic's knowledge-work-plugins repository on GitHub, gives this setting as the environment variable `ZVA_ENV`. It sets the deployment region for Zoom Virtual Agent, and the value is either `us01` or `eu01`. The variable belongs to the Web Embed Runtime group, next to `ZVA_API_KEY`.

Amara replaces the guess with one of the two listed values:

```bash
export ZVA_ENV="us01"
```

A deployment in the other region would use `eu01` in the same place.